**Linked organization** means a workload organization under the one parent organization of a Claude Enterprise tenant. The parent centralizes identity, SSO and SCIM for all of them. Once the Compliance API is enabled at the parent level, the change cascades to each linked organization, whether it is on claude.ai or Claude Console. A linked Claude Console organization without Enterprise Frontier Safeguards (EFS) has nothing to turn on in Claude Console. Its admins ask whoever manages the parent organization to enable the API, or they contact their account team.